**Rows returned by `GET /v1/organizations/analytics/cost`**

`GET /v1/organizations/analytics/cost`, the Claude API's beta Get Cost By Dimension endpoint, returns one row for each combination of the dimensions requested in `group_by[]` that has cost in the range. Setting `time_bucket_width` adds the time bucket to that combination. Rows are ranked by spend or ordered by time bucket, and every combination is delivered across pages instead of a capped top set. A request with neither `group_by[]` nor `time_bucket_width` gets a single row that aggregates the whole range.